**What do I use in place of prefill on Claude Haiku 5.5?**

*Our code ends `messages` with assistant text in several places, for different reasons. Claude Haiku 5.5 rejects that. Is there one replacement?*

There isn't a single one. A prefill, meaning a final assistant turn that the model continues, returns a 400 error on Claude Haiku 5.5, and the substitute depends on what it did:

* **Controlling output format:** use structured outputs. For classification, tools with enum fields are an alternative.
* **Avoiding preambles:** request a direct answer in the system prompt.
* **Continuing a cut-off response:** put the request in the user message, for example "Your previous response was interrupted and ended with `[previous_response]`. Continue from where you left off."
* **Reminding the model of context:** include the reminder in the user turn.

In every case, `messages` ends with a user turn.